**Briefing: the case for defenders on Anthropic's cybersecurity solutions page**

**The call to act.** Anthropic addresses defenders in industry, research, open source and government, and sets them two tasks. The immediate one is to find and fix what is exposed today. The longer one is to build a durable advantage that pushes vulnerabilities ever closer to zero.

**The evidence from Mozilla.** Mozilla's releases are the page's main example of defenders gaining ground. Its March 2026 fixes addressed vulnerabilities found by Claude Opus 4.6, a model Anthropic credits with finding hundreds of bugs in open source software that decades of human review had not caught. The April release, produced with Claude Mythos Preview, carried 271 more fixes, which was over 20 times Mozilla's monthly average. People kept the final say: the model widens what gets reviewed, and humans choose what gets patched.

**What security leaders said.**

- Bobby Holley, CTO of Firefox: "Defenders finally have a chance to win, decisively."
- Igor Tsyganskiy, EVP of Cybersecurity and Microsoft Research, Microsoft: "As we enter a phase where cybersecurity is no longer bound by purely human capacity, the opportunity to use AI responsibly to improve security and reduce risk at scale is unprecedented."
- Anthony Grieco, SVP & Chief Security & Trust Officer, Cisco, said AI capabilities have crossed a threshold that fundamentally changes the urgency required to protect critical infrastructure from cyber threats, "and there is no going back."